**Entry blocks of `multiagent.coordinator.agents`**

Each entry of `multiagent.coordinator.agents` on the `anthropic_beta_agent` resource (Anthropic Terraform provider) has three optional nested blocks: `advisor`, `agent` and `self`. The list names the agents that the coordinator may spawn as session threads. `self` has no attributes and is written as an empty object. One warning applies to it: if a `self` entry is replaced with another agent outside Terraform, the plan does not show the change.

```terraform
multiagent = { coordinator = { agents = [{ self = {} }] } }
```